Midway through an acquisition, a deal lead opens the shared diligence grid and cannot tell which answers anyone on her team has checked, or what question a given column was meant to ask. The spreadsheet from the corporate-legal plugin's `/tabular-review` skill (anthropics/claude-for-legal on GitHub) carries two features that answer her. Every data column has its own `Verified` column, blank by default, which the reviewer marks. The skill calls this the verify/flag pattern that makes the table auditable, since the deal team can see at a glance what a human has actually checked. The workbook also includes a `_schema` sheet containing the column definitions, so the file is self-documenting.